**Someone moved to Chat and Cowork unified on the 15th and never went back to plain chat. Why does the Claude Enterprise Analytics API include them in both monthly counts?**

Weekly and monthly counts look at the whole window. A user can be included under chat or Cowork and also under Chat and Cowork unified, the experience that brings Cowork's features into claude.ai chat, whenever the window holds activity of both kinds. The two kinds do not have to fall on the same day.

Your case fits this: the days before the 15th stay under chat, and later days feed `chat_cowork_unified_monthly_active_user_count`. A weekly window that spans the switch can do the same with `chat_cowork_unified_weekly_active_user_count`. The overall active user counts for the organization do not change because of the switch.